# Post-incident review: the cleanup command that erased every `ant` profile

**Summary.** After a short Claude Admin API task, an engineer ran a logout command to get rid of admin access and lost all saved `ant` CLI profiles and credentials on the laptop.

**Timeline.** The engineer logged in with `ant auth login --profile admin --scope "org:admin" --base-url https://api.anthropic.com`. Using a dedicated profile was correct, as it keeps ordinary commands away from elevated access. The engineer skipped `ant profile list`, so there was no note of which profile had carried the `*` marker.

Midway through, the API answered 401. The engineer suspected a broken profile. The cause was the short life of `org:admin` OAuth tokens, and the remedy was to run the export again:

```bash
export ANTHROPIC_AUTH_TOKEN=$(ant auth print-credentials --profile admin --access-token)
```

At the end the engineer ran `env -u ANTHROPIC_BASE_URL ant auth logout --all`. That command removes every profile and credential. It is meant for the case where no other profile exists, and this laptop had two.

**Correct exit.** Run `unset ANTHROPIC_AUTH_TOKEN`, then `ant profile activate` with the profile that was marked before the login. If nothing was marked, or `admin` was, pick another profile.

**Second finding.** The engineer had properly unset `ANTHROPIC_BASE_URL` before the export, so the team gateway never got the admin token. The variable was never restored, though, and that shell's calls skipped the gateway for the rest of the day.

**Actions.** Record the active profile first. After a login, run `ant profile set base_url https://api.anthropic.com --profile admin`, because an existing profile retains its first login's base URL. Restore the variable or close the shell.